**Which template fits a design or a shared document**

For a document your colleagues will read and edit, pick Claude Docs; for a visual design, pick Claude Design. Both are artifact templates from your claude.ai account, and you can start them in Claude Code. Sheets, Whiteboards, or Data may also be on the account, and asking Claude for a list of available artifact templates shows what the session has. Artifacts come with Pro, Max, Ultra, Team, and Enterprise plans, and Team and Enterprise organizations need the template turned on.